One reply event is enough for a custom tool call that is already cleared to run. A TypeScript client for Claude Managed Agents executes the tool with its own function (`callTool` here) and returns the output, referencing the call's event ID:

```typescript
{
  type: "user.custom_tool_result",
  custom_tool_use_id: event.id,
  content: [{ type: "text", text: await callTool(event.name, event.input) }]
}
```

No `user.tool_confirmation` comes before it. The client recognizes such a call by the `agent.custom_tool_use` event's `evaluated_permission` field holding `"allow"`; confirmations belong to calls marked `"ask"`.